**A gateway rule that stamps the same header on everything**

A fitness-coaching company sends all of its Claude traffic through one internal gateway. Workout-plan agents run on a self-hosted Claude Managed Agents server, and an older feature still calls Anthropic's hosted service. To get file uploads working, someone configured the gateway to add the file beta to every outgoing request, and the hosted calls began to be refused.

The value `self-hosted-files-2026-12-09` enables the Files API, which is in preview on self-hosted servers, and it is meant for those servers only. The hosted service refuses it. Removing it everywhere isn't the answer either, because the self-hosted server returns `400` for file requests that lack it. The gateway rule therefore has to depend on the destination: it adds the value to the `anthropic-beta` header for the company's own server and leaves it off requests bound for the hosted service.